**I've already connected a ride app to Claude, so why did it stop and ask me to pick a connector instead of just using it?**

That's expected for some categories. Claude can ask you to choose before it uses certain connectors, such as those for music, restaurant booking, and rides. It shows the connectors that fit your request and waits for your pick, even when one of them is already connected.

Claude can skip the question in three cases: you name the connector, you've used it for that kind of request before, or you've told Claude to use it. Other connectors you've connected can be used without this step.